Starting a session on a self-hosted Claude Managed Agents server takes two identifiers, one for the agent and one for the environment. These are example values:

```bash
export AGENT_ID=agent_011CYm1BLqPXpQRk5khsSXrs
export ENVIRONMENT_ID=env_01595EKxaaTTGwwY3kyXdtbs
```

Which environment you have depends on the install. Helm charts produce `default`, the quickstart stack produces `compose-sandbox`, and for workers of your own the admin CLI has already shown the ID. To turn a name into an ID, run `ant beta:environments list`.